# Worked Example: Reviewing a Zoom Linux Bot Against the Plugin's Templates

A developer submits a Zoom Meeting SDK bot for review, and a colleague compares it with the Meeting SDK Linux reference in the partner-built Zoom plugin (anthropics/knowledge-work-plugins).

**Check 1: the settings file.** The bot uses `config.json`, the reference's alternative to `config.txt`. All seven keys are present: `meeting_number`, `token`, `meeting_password`, `recording_token`, `remote_url` (an auth endpoint), `useJWTTokenFromWebService` and `useRecordingTokenFromWebService`. The developer left the last two values unquoted, whereas the template writes them as strings such as "false".

**Check 2: missing overrides.** In `MeetingServiceEventListener`, which implements `IMeetingServiceEvent`, the developer kept only the status handler. The template also carries four empty overrides, and the reference warns that every pure virtual method of a listener interface must be implemented:

```cpp
void onMeetingStatisticsWarningNotification(StatisticsWarningType type) override {}
void onMeetingParameterNotification(const MeetingParameter* param) override {}
void onSuspendParticipantsActivities() override {}
void onAICompanionActiveChangeNotice(bool isActive) override {}
```

**Check 3: the co-host condition.** The bot's `MeetingParticipantsCtrlEventListener` calls its co-host callback on every co-host notification. The template, which implements `IMeetingParticipantsCtrlEvent` from `meeting_service_components/meeting_participants_ctrl_interface.h`, requires `isCoHost` to be true first:

```cpp
void onHostChangeNotification(unsigned int userId) override {
    if (onIsHost) onIsHost();
}
void onCoHostChangeNotification(unsigned int userId, bool isCoHost) override {
    if (isCoHost && onIsCoHost) onIsCoHost();
}
```

The empty bodies for `onUserJoin`, `onUserLeft` and `onLowOrRaiseHandStatusChanged` match the template and need no change. So do the four empty overrides in the bot's `AuthServiceEventListener`: `onLoginReturnWithReason`, `onLogout`, `onZoomIdentityExpired` and `onZoomAuthIdentityExpired`.

Before approving, the reviewer verifies each signature in the SDK header files, since the reference notes that its samples may have outdated method names.